**Resuming a Claude Code session that was never named**

Skipping the naming step still leaves a way to resume a Claude Code session by label. Claude Code sends a background request to its small/fast model (normally Haiku-class), which condenses the opening prompt into a brief summary that `/resume` and `claude --resume` accept. This label is the generated title. It is missing for `claude -p` runs launched straight from a script or shell. To keep terminal sessions and Agent SDK sessions from receiving it, give `CLAUDE_CODE_DISABLE_TERMINAL_TITLE` the value `1`.